**We have negotiated rates. Can Claude Code's cost estimate reflect them instead of list price?**

Yes, through a `modelPricing` table. By default, the dollar figure in Claude Code's `/usage` command is calculated locally from token counts at list price. An administrator can add a `modelPricing` table to your organization's managed settings, and the figure then uses your contracted rates.

Developers can tell when this is active. While the table is in effect, the `Estimated cost` line in the Session block of `/usage` carries the note `at your organization's configured rates`. Even with contracted rates applied, the number remains an estimate computed by Claude Code, so it doesn't replace authoritative billing.